**Which Console page lists the ID?**

*Config file needs the whole-app EFS profile ID. Console made the profile after I said No about end users. Where is it?*

Open the **User profiles** page in the Claude Console and copy the ID from there. That page is where you get the ID of the user profile that the Console creates or selects when you answer **No** to the end-user question with Enterprise Frontier Safeguards (EFS) selected.

The copied value is what you send in the `anthropic-user-profile-id` header on every request, through the workspace with EFS on. Having the ID doesn't mean the profile is approved, so wait for Anthropic's approval. If another profile is already approved for your whole application, that one's ID belongs in your config instead.